A data analyst has logs from a multi-step Claude agent for a library help desk, one row per model call. She needs two numbers per task: the total wait and the wait before a patron would see anything.

The Claude Cookbook's latency eval for the Claude API defines both. A task's seconds are the sum of its calls' TTLTs, where TTLT (time to last token) is how long a call takes to return its entire response. One example task on Claude Opus 5.5 had calls of 1.0s, 1.5s, and 2.6s, totaling 5.1s.

The first visible token comes from the task's first call only. She takes the time that call returned its first token, counting a thinking token, and adds the time it spent thinking. That second part is an estimate: the call's thinking tokens divided by its output speed.